An in-house employment lawyer has just finished answering setup questions about states, handbooks and termination memos. She worries that one hurried answer is now locked in somewhere she cannot see. She was using the employment-legal plugin from Anthropic's claude-for-legal GitHub repository, and its setup skill, cold-start-interview, addresses this worry at the end. The skill tells Claude to close by saying where the configuration was written:

```
~/.claude/plugins/config/claude-for-legal/employment-legal/CLAUDE.md
```

Claude is told to describe this as "a plain text file you can read and edit directly" and to add: "Anything you answered can be changed." The lawyer can open the file, read what was recorded from her interview, and correct the hurried answer herself. The plugin's README adds that the configuration stored at this path survives plugin updates.